Producing work and assessing it are kept apart when a Claude Managed Agents (beta) session pursues an outcome, meaning a task with a rubric that defines "done". Say the agent builds a dataset and one criterion is unmet: the agent hears about that specific gap from something that scored the iteration in an independent context window. That separate scorer, which checks each iteration against the rubric, is the grader.